Running a Zoom automation backend in production alongside its token cache can be done with two Docker Compose services. One, named `redis`, uses the image `redis:7-alpine`. The other, `automation-service`, lists `redis` under `depends_on` and is configured with four environment variables: `ZOOM_ACCOUNT_ID`, `ZOOM_CLIENT_ID`, `ZOOM_CLIENT_SECRET` and `REDIS_URL=redis://redis:6379`. That setup is the `docker-compose.yml` given in "Backend Automation with Server-to-Server OAuth", a guide in the Zoom plugin for Claude.